A dependency-upgrade bot abandons a slow install partway through. Its next attempt fails on a stale lock, and one downloaded file turns out to be incomplete.

The bot runs in a Claude Managed Agents (beta) cloud environment with async tools, where the agent starts scripts that make its calls. When the agent ends a script, the server also ends that script's running command and the background processes that the command started. The command can't clean up, so it can leave locks or partly written files behind.

The same thing occurs when the server ends a script at the memory limit, the cap on what a thread's open scripts use together. The developer can instruct the agent to look for leftover locks and verify files before retrying, since the ended command's own cleanup code can't be counted on.